Two co-founders of a restaurant-ordering startup disagree. Jonas wants to block out one month, write all the paperwork about how the product meets its rules and standards, and be finished. Leila suspects the paperwork will go stale as features ship.

Anthropic's Founder's Playbook for building an AI-native startup sides with Leila. It advises founders in the Launch stage, which follows the MVP stage, to build the compliance workstream into their development cycle rather than running it as a one-time project. The reason it gives is that compliance documentation needs to be continually maintained and updated.

In the playbook's sequence, this step comes after a Claude Code scan of the codebase against the frameworks the target market requires, and after Claude helps prioritize the fixes. For Jonas and Leila, compliance becomes ongoing work carried out as part of development.